**Q: If I install several claude-for-legal plugins, including law-student, do I have to answer the company questions every single time?**

A: You don't. The law-student cold-start-interview skill looks for a shared company profile at:

```
~/.claude/plugins/config/claude-for-legal/company-profile.md
```

When the file exists, the skill reads it and shows a one-line summary of your name, practice setting, company, industry and jurisdictions. If you confirm it, the company questions are skipped, and you can say "update" to change the shared profile instead. When the file is missing, the skill asks the company questions and writes the profile following the template `references/company-profile-template.md` in the plugin root. It then tells you that the other legal plugins will read the profile and skip those questions.